Analytics chat, the Claude feature for asking plain-language questions about an organization's usage, is available on the Enterprise plan. It has no separate permission of its own: access requires the same permissions as the rest of the analytics dashboard. As a quick check, anyone who can already see the All activity view under Analytics can also use analytics chat.